**Desktop extensions (`.mcpb` and `.dxt`) in an `org-plugins/` plugin**

A desktop extension is a `.mcpb` or `.dxt` file that bundles a local MCP server. In Claude Desktop 20.10192.0 or later, a plugin in `org-plugins/`, the organization plugins directory of Claude Desktop on 3P, can include one. Put the file in the plugin's folder and give its path from that folder in `plugin.json`:

```json
"mcpServers": "./internal-search.mcpb"
```

Claude Desktop doesn't start a file that requires a setting from the user, such as an API key, or a file that `plugin.json` names by its web address. Earlier versions start no such file from this directory.